After an hour of debugging a mobile app with Claude Code, Hana cannot tell by listening where her own questions end and Claude's answers begin, and she wants to find the command that ran twenty minutes ago.

Claude Code's screen reader mode, which she can start with `claude --ax-screen-reader`, begins every transcript message with a label that her screen reader announces:

- `you:` marks her messages.
- `claude:` marks Claude's replies.
- `thinking:` marks Claude's thinking.
- `tool:` marks tool activity, such as a file edit or a command run.

The labels are searchable text in the terminal's scrollback, the history of earlier output. To find the command, Hana searches the scrollback for `tool:` and moves from match to match. Searching for `claude:` takes her through the replies, and `you:` takes her through her own questions.